**Never seen a 529 before. Do I treat it like a 503?**

Yes. The Claude Compliance API groups 502, 503, 504 and 529 together as transient errors. Retry them with exponential backoff, meaning that each wait is longer than the one before by a multiplying factor.

There are two limits on that rule. First, look at the `x-should-retry` response header, and do not retry when it is `false`. Second, three cases are exceptions to the general policy: local sessions (sessions that run on users' machines) being temporarily unavailable, a delete that was not run, and Security posture errors. If your client reads local sessions, deletes resources or calls the Security posture endpoint, account for those cases separately instead of relying on the generic backoff path.